**What travels with a local session**

Kofi has debugged a flaky test suite for two days in a local Claude Code session in the desktop app, pasting logs as he went. Before handing it to the conversation that coordinates his testing work, he wonders whether he must paste those logs again.

He doesn't. In Claude Code Projects (public beta), **Move to project** in the session's menu copies part of a local session into a thread, a separate session within the project. The copy holds his messages, including anything pasted, Claude's replies, and details such as the title, folder path, remote host, and tool names. Attached files can move too, apart from code and text files in the session's folder.

The app also sends the repository's address and any remote host name to Anthropic when he opens the menu and when he moves the session. Enterprise plans don't offer **Move to project**.